Consider a Claude API organization allowed 2,000,000 input tokens per minute on a model, with one workspace held to 1,500,000. While that workspace is idle, the others can draw on the full 2,000,000. If it consumes 1,000,000, they have 1,000,000 between them, and at its full 1,500,000 they are left with 500,000. The 1,500,000 figure is a ceiling on that workspace rather than a share set aside for it, which is how a workspace rate limit operates.